# Briefing for reviewing counsel: reading a Policy Redraft Memo

The `/regulatory-legal:policy-redraft` skill in Anthropic's claude-for-legal repository delivers its work as a Policy Redraft Memo, a proposed markup of a policy for internal review.

**Look above the header first.** A `⚠️ RULE STATUS UNVERIFIED` banner over the work-product header means the rule could not be confirmed as in force. It warns that final rules are frequently stayed, enjoined, delayed or rescinded after publication, and says not to apply the redraft until the status is confirmed at the Federal Register docket or with outside counsel. In that case each effective or compliance date reads `[effective date per published rule — status unverified]`.

**The reviewer note has five items:**

- *Sources* shows whether CourtListener, the research connector, verified the cites, or whether they come from training knowledge and must be verified.
- *Read* names the policy sections reviewed and those not read.
- *Flagged for your judgment* gives the number of `[review]` items, or none.
- *Currency* reports rule status as verified or unverified.
- *Before relying* lists what to do before depending on the draft.

**The body** identifies the gap, regulation and policy, with the status "PROPOSAL — not yet reviewed or approved". A Bottom line follows in three sentences: what the gap is, what the redraft does and what needs review. After the marked-up sections comes a change summary table with the columns #, Provision, Current, Proposed, Why and Verify. A checklist and a list of next-step options finish the memo.

**The checklist sets five tasks before applying.** Confirm that this is the current approved version of the policy. Verify the rule status and effective date through the Federal Register docket or outside counsel. Get the policy owner's review. Follow the policy-change approval process. Update the gap tracker when the change is applied and approved, not before.